`event.partial_json` holds one fragment of tool input during Claude API streaming in the Anthropic Ruby SDK. Tool input is the set of arguments for a tool call, and it arrives in pieces. The value is read from events of class `Anthropic::Streaming::InputJsonEvent`, so the loop checks `is_a?` first, because `stream.each` yields other events too. This applies to a new stream created with `tools:`; below, `tools` and `messages` hold the tool definitions and the conversation.

```ruby
stream = client.messages.stream(
  model: :"claude-opus-5-6",
  max_tokens: 64000,
  messages: messages,
  tools: tools
)

stream.each { |event| print(event.partial_json) if event.is_a?(Anthropic::Streaming::InputJsonEvent) }
```